Knowing the company's messaging app isn't enough for a release coordinator, who needs his customized Claude plugin to use the actual names of the rooms and groups where updates get posted. The cowork-plugin-customizer skill in Anthropic's knowledge-work-plugins repository has a separate entry for this in search-strategies.md, its reference file of query patterns for gathering organizational context. Under channel/team names, it suggests this search:

```
"standup" OR "engineering" OR "releases"
```

The reference then says to look for channel naming patterns, meaning regularities in how the company labels its channels. This entry sits under "Finding Organization Values." It is distinct from the chat entry under "Finding Tool Names," which searches "Slack" OR "Teams" OR "Discord" to learn which product is in use. The coordinator's question concerns the names inside that product, so the channel/team names search is the one that applies.